**What's the weird `�` at the end of Claude Code's "No shell command ... was run" error? Encoding glitch?**

It's deliberate. Claude Code ends the message with the `` !`<command>` `` dynamic context command that the Bash or PowerShell tool refused, and prints `�` in place of each refused character. A Bash tool example:

```text
No shell command in /my-skill was run, because the Bash tool does not accept one of them: command contains control characters that would be hidden in the approval dialog. Unprintable characters are shown as � below: remove them from the skill or command file, or from the arguments or options substituted into it.
build.sh --target�dist
```

Locate each `�` and remove the character it represents. It may be in the skill or command file itself, or in the arguments or options substituted into the file.